Theme-park guests standing in line type questions into a Claude-powered chat, such as which rides suit a small child. Session recordings show some of them tapping the screen impatiently before any reply appears. The developer needs a number that captures that opening silence.

The metric is time to first token (TTFT). It measures the time a language model takes to generate the first token of its output after receiving a prompt, a token being the smallest individual unit of a language model. TTFT indicates responsiveness and is particularly relevant for chatbots, interactive applications, and real-time systems where users expect quick initial feedback.

It is narrower than latency, the delay between submitting a prompt and receiving the generated output. The developer tracks TTFT as its own figure and aims to lower it, since a lower value means the response starts sooner.